Anyone looking for lessons on the web search tool, the text edit tool, the batch tool or tools for structured data can find all four in Claude Academy's course "Claude with Google Cloud's Vertex AI." Earlier lessons in the same module teach the mechanics: tool functions and schemas, how to handle message blocks, how to send tool results, multi-turn conversations with tools, and working with multiple tools. That module is "Tool use with Claude."